FORMS.md in the pdf skill of the anthropics/skills repository converts coordinates measured inside a zoomed crop back to full-image coordinates by adding the crop's offset, the point in the page image where the crop starts:

```
full_x = crop_x + crop_offset_x
full_y = crop_y + crop_offset_y
```

In its worked example, the crop started at (50, 120) and the entry box starts at (52, 18) within the crop. That gives entry_x0 = 52 + 50 = 102 and entry_top = 18 + 120 = 138.